Several terminals or IDE windows running Claude Code on Amazon Bedrock can fail their STS credential check at the same moment. If they share the same `awsAuthRefresh` command and the same credentials, a single process runs the command while the others hold off and wait for that run. The wait has a limit: after 60 seconds with a request pending, a waiting process starts the command on its own. To disable this coordination, set `CLAUDE_CODE_DISABLE_AUTH_REFRESH_LOCK` to `1`.